When a component or app built on the Zoom Meeting SDK for Linux is torn down, its listeners and subscriptions should be removed, and the app should exit the meeting and free SDK resources cleanly. Ahead of any release update, developers should also look again at the quarterly windows in which Zoom enforces versions. Both sets of advice sit in the cleanup and upgrade posture step of the Meeting SDK Linux preflight runbook, which belongs to the Zoom plugin in Anthropic's knowledge-work-plugins repository.